**Worked example: checking eligibility for Enterprise Frontier Safeguards**

A company uses Claude Models on Google Cloud (Anthropic managed) and wants Enterprise Frontier Safeguards (EFS), which is in beta. It has two organizations. Organization A has HIPAA readiness turned on. Organization B doesn't, and runs internal tools. The company holds a Business Associate Agreement (BAA) with Anthropic, which HIPAA readiness requires, has no Legacy Zero Data Retention arrangement, and takes part in the Cyber Verification Program.

**Organization A** is out. HIPAA readiness makes an organization unable to get EFS. It remains the right home for any workload with protected health information (PHI), because EFS isn't HIPAA-eligible, falls outside the BAA, and must never receive PHI.

**Organization B** is a candidate. The company's BAA alone doesn't stand in the way on this platform, although the same agreement rules out EFS on two other platforms.

**Approval** comes next. Only eligible organizations can get EFS, so if Anthropic hasn't approved Organization B, the company applies first.

**Intended use** fits. Internal tools meet the internal-use limit. Offering EFS to the company's customers would need Anthropic's approval.

**Other programs** need a check. The Cyber Verification Program can be combined with EFS, but some Anthropic access programs can't, so the company tells its account team or Anthropic support which programs each organization uses.

The company pursues EFS in Organization B and sends no PHI to the workspaces where EFS is turned on.